"Give every agent its own machine-in-a-machine and we're as safe as we can be," an architect tells his team as they plan an Agent SDK deployment. He is partly right.

A virtual machine provides hardware-level isolation through CPU virtualization extensions. Each VM runs its own kernel, which creates a strong boundary: a vulnerability in the guest kernel doesn't directly compromise the host. That suits Claude Code or Agent SDK deployments that need kernel-level isolation.

VMs are not automatically more secure than alternatives like gVisor, though, which protects the host kernel by intercepting a container's system calls in userspace. The security of a VM depends heavily on the hypervisor and on the device emulation code. Both approaches are rated excellent with correct setup, with high performance overhead for VMs and medium to high overhead for gVisor.